An unfinished answer returned as the final message, with no error, can appear when a Claude API agent uses server-side tools through an old SDK tool runner (a beta feature). The runner stopped at a paused turn and handed that turn back. This happens in Python before `anthropic` 1.1.0 and in TypeScript before `@anthropic-ai/sdk` 0.121.0. Code on those earlier versions should use a manual loop that checks for `stop_reason: "pause_turn"` and resumes.